A study app splits textbook chapters into pieces before sending them to Claude. The developer sizes those pieces with a spreadsheet of counts she gathered months ago on a different Claude model, and she needs figures she can trust for the model she is about to adopt.

Claude Platform's token counting feature gives exact counts, and it should be used with the model she plans to run. Tokens are the smallest units that a language model processes, and the number of characters per token changes with the model and the language. For example, Claude 4.7 and later models and Claude Mythos Preview use a newer tokenizer that produces approximately 30 percent more tokens for the same text than earlier models. Counts from her old model may not carry over, so the chapters should be recounted with the intended model.